The priority of a computer use project decides which Claude model fits, according to Anthropic's best-practices guide of May 13, 2026. Low latency points to Claude Haiku 4.5. Stronger reasoning, especially with high-resolution screenshots, points to Claude Opus 4.7. Advanced workflows may split the work, giving planning and decision-making to a reasoning model and the mechanical clicks to Sonnet or Haiku, an arrangement called the orchestrator + sub-agent pattern. For most clicking tasks, the best balance of accuracy, reasoning and cost makes Claude Sonnet 4.6 the recommended starting point.